# Review of a draft Claude Tag rollout checklist

An admin drafted these notes for managing Slack connections in Claude Tag. Each line is followed by the reviewer's comment.

**Draft: "We need to create our first pairing after setup."**
Incorrect. A workspace pairing links one Slack workspace, or an Enterprise Grid, to the Claude organization so `@Claude` can run there, and the first one already came out of setup. The remaining work is adding more.

**Draft: "Paste the pairing code and we're finished."**
Steps are missing. Start at **Claude's access > Channels > Slack** (`https://claude.ai/admin-settings/claude-tag/channels/slack`) and, on the **General** tab, click **Connect new** under **Connected workspaces**. Paste the code into that dialog. Once it's accepted, click **Next**, finish the other steps, and click **Launch Claude** on the final one.

**Draft: "No way to confirm it worked."**
There are two signs. The workspace shows as **Active** in **Connected workspaces**, and the **Channels** tab gains a row for it.

**Draft: "The new workspace will replace the one we used with Claude in Slack."**
It won't. For an organization that used the earlier Claude in Slack app, the new workspace is added next to the existing one.

**Draft: "If we pair our Grid to the wrong Claude organization, we can switch with no loss."**
Please add a warning. Moving a Grid-wide pairing begins with an Owner in the Claude organization that holds it disconnecting the Grid. That step deletes Claude-side data for all the workspaces the Grid-wide pairing covered, although messages Claude posted earlier stay in Slack.